`GET /v1/organizations/plugins/{plugin_id}` belongs on both sides of a version upload in the Claude Enterprise Plugins API. Call it first and record `latest_version_id`, which you need in order to work out whether a failed upload was stored. Call it again afterward and compare `served_version_id` with the `id` that the upload returned; a match means members are served your version. In the Anthropic Python SDK:

```python
client = anthropic.Anthropic()
plugin_id = "plugin_01Hq3vX8kZcN2mB7pR4tY9wL"

before = client.organization.plugins.retrieve(plugin_id).latest_version_id

with open("dist/sales-toolkit.zip", "rb") as archive:
    version = client.organization.plugins.versions.create(plugin_id, files=[archive])

plugin = client.organization.plugins.retrieve(plugin_id)
print(plugin.served_version_id == version.id)
```